**Q: I pass a list of capabilities to the Zoom Apps SDK's `config()` call. How do I find out which of them the user's client can't actually provide?**

Read `unsupportedApis` on the object that `zoomSdk.config()` returns. It names the requested capabilities that are unavailable in the current Zoom client version. The migration guide in the Zoom plugin's zoom-apps-sdk skill advises checking it after `config()` and degrading gracefully when something is missing. Its example uses `'newFeature'` as a stand-in for a capability that the client may lack:

```javascript
const config = await zoomSdk.config({
  capabilities: ['authorize', 'getMeetingContext', 'newFeature'],
  version: '0.16'
});

if (config.unsupportedApis.includes('newFeature')) {
  console.log('newFeature not available in this client version');
  // Graceful degradation
}
```

The guide recommends this check in addition to calling `zoomSdk.getSupportedJsApis()` before using an API.